`quickdesign video subtitle` is the QuickDesign CLI command that the quickdesign skill, in the anthropics/claude-plugins-community repository, tells Claude to always use for burned-in captions on UGC (user-generated-content style) ad videos. Claude runs it after the video has been generated. Behind the command is the fal-ai/workflow-utilities/auto-subtitle endpoint, which applies ElevenLabs ASR (automatic speech recognition) to the actual audio track to get word-level timing and then renders the styled captions with libass.

```bash
quickdesign video subtitle ./final.mp4 -o ./final-subbed.mp4 --wait
```